A technical writer, Graham, has an agent revise a docs site over a series of prompts. His script remembers only the first restore ID, so undoing anything means undoing everything.

The Claude Agent SDK's "multiple restore points" pattern for file checkpointing fixes that. Every prompt that starts a turn is a checkpoint with its own UUID. The pattern stores each UUID in an array along with metadata, and after the session completes he can rewind to any previous checkpoint. In TypeScript the record looks like this:

```typescript
interface Checkpoint {
  id: string;
  description: string;
  timestamp: Date;
}

checkpoints.push({
  id: message.uuid,
  description: `After turn ${checkpoints.length + 1}`,
  timestamp: new Date()
});
```

The push runs for each replayed prompt in the stream. Graham also captures the session ID, since a later rewind means resuming the session with an empty prompt and calling `rewindFiles()` with the chosen `id`.